A logistics-robotics firm has a Claude Enterprise organization, and its programmers use Claude Code with nothing retained. When the IT manager proposes bringing in the firm's own encryption key, a programmer objects that he once hit a rule making the two mutually exclusive.

The rule he remembers belongs to a different product. On Claude Platform, customer-managed encryption keys (CMEK) and legacy zero data retention (Legacy ZDR) can't share a workspace. On Claude Enterprise, an organization can use CMEK and Claude Code zero data retention (ZDR) together, so the firm can adopt CMEK without dropping Claude Code ZDR. If it also builds on Claude Platform, the workspace rule applies there: a key needs a workspace with Standard data retention (30 days) or one using Enterprise Frontier Safeguards (EFS), which is in beta.